Every Monday, Rosa pastes the same long dependency-audit instructions from a notes file into a new Claude Code background session.

Packaging the task as a skill lets her start that workflow repeatedly without retyping. In agent view, the research-preview screen opened with `claude agents`, typing `/` in the dispatch input at the bottom suggests skills and commands. Skills, her own commands, and prompt-expanding built-ins such as `/init` are sent to a new background session as its first prompt.

Other built-in commands behave differently. A few, such as `/model` and `/login`, run in agent view itself. If she sees the hint `isn't available in agent view`, the built-in command she entered didn't run. To run it, she attaches to a session by selecting its row and pressing `Enter`, then enters the command there. What she typed stays in the input next to the hint, ready to edit.